`/security-scan` is the Opsera DevSecOps plugin's command for scanning a codebase for vulnerabilities and secrets:

```
/security-scan
```

The plugin's listing in the Claude plugin marketplace names four areas that its security scanning covers. These are SAST (static application security testing), container security, infrastructure-as-code checks and secret detection.